**Why the encoded size is the one to check**

The size of an image file on disk is not the number that decides whether the image is small enough to send to Claude. What counts is how large the image is once it has been base64 encoded, and that result can be no more than 10MB. This 10MB ceiling, taken after encoding, is the Claude API's per-image size limit.